Claude writes code for a football analytics app that loops over matches and fetches player statistics through the app's custom tool. Some fetches are slow, so the developer would like to reply "still working" to those, as the app does for its background highlight tagging jobs.

That isn't possible for these calls. With programmatic tool calling on the Claude Messages API, a `tool_use` block whose `caller` field names code execution is a call that Claude's code made. Such a call can't be async, so it must be answered with a final result.

The app should check `caller` before choosing how to reply, and finish the fetch before answering. The tagging jobs aren't blocked: a late result of another async call, meaning one sent after that call's first result, can go in the same message as the final statistics result.